At a game studio, the art team and the engineering team describe different setups for the same Claude plugin. Administrator Yuki needs to work out whether a recent admin change applied to the whole company or to one team only.

The Compliance API activity feed (`GET /v1/compliance/activities`) shows the level of each change. A `plugin_installation_preference_updated` activity, logged when an org admin changes a plugin's installation preference, has two fields for group-level overrides. `group_id` is the tagged ID of the group, and `group_name` is the group's name. For an org-level change, `group_id` is null.

Yuki can sort the records with one test. When `group_id` holds a value, the change concerned that group's override, and `group_name` supplies a readable label. When `group_id` is null, the change was made at the organization level. Both fields are optional and nullable.